**I teach a class with very mixed reading levels, and rewriting the same textbook page three times is wearing me out. Can Claude produce the different versions for me?**

One of the example tasks for Claude Cowork is exactly this: adapting a standard textbook page to every reading level. In it, Claude Opus 5.5 reads a single source page in detail and returns a finished file for each audience that needs it. One textbook spread becomes a slide deck plus reading handouts at three levels.

Cowork is built for handing off work like this. You brief Claude on the page and the audiences, step away, and come back to files that are ready for your review.